**In February 2027 I chatted for a week, then filed the session under a project. Does that project's cost row absorb the first week?**

It doesn't. Claude usage and cost reports by project (beta, header `analytics-usage-cost-2026-08-24`) treat usage from before a session was added to a project as unassigned usage. For anything dated December 15, 2026 (UTC) or later, unassigned usage stays in the rows with no project, and filing the session afterward doesn't pull it in. Your first week falls after that cutoff, so look for it in the no-project rows.

The exception covers only unassigned usage from before December 15, 2026 (UTC). That older usage can be listed under the session's project, provided the project's ID starts with `claude_proj_`.